A news-summarizing service wraps each Claude call in home-made retry code: when a request is declined, it sends the same request to a second model. Server-side refusal fallback, a beta feature of the Claude API, moves that step into the original call.

In the Anthropic C# SDK, these two properties go on the `MessageCreateParams` from `Anthropic.Models.Beta.Messages`, sent through `client.Beta.Messages`:

```csharp
Fallbacks = new Default(),
Betas = ["server-side-fallback-2026-07-01"],
```

`new Default()` is the API's `"default"` form. A decline in a category with a recommended fallback model is re-served by that model, while other refusals stand. Including both properties is the recommended default for code that uses `claude-fable-5-2`, `claude-fable-5-1`, `claude-opus-5-6`, `claude-opus-5-5`, `claude-opus-5`, `claude-sonnet-5-6` or `claude-sonnet-5-5`. The feature is documented only for the Claude API and Claude Models on Google Cloud (Anthropic managed).